**Building a "Sources" list under an answer**

A chat interface that lists clickable references needs a link target and a label for each one. With Claude Messages API search result citations (type `search_result_location`), both are taken from the `search_result` block you originally sent. The link target, which may be a URL or an internal identifier such as `kb://article-1234`, returns in the string field `source`. The label returns in `title`. Because that field's type is string or null, the interface needs a fallback for a missing label, such as displaying the `source` value.